**We already have the Claude app in our Slack workspace. Am I right that the Claude Code feature builds on that app and isn't a separate one?**

That's right. Anthropic described the Claude Code and Slack integration, announced on December 8, 2025, as an expansion of its existing Claude app for Slack. What it added is the ability for Claude to relay tasks from Slack to Claude Code on the web. You make the request in Slack through the Claude app, and Claude passes coding tasks along to a Claude Code session. For that routing to work, you need access to Claude Code on the web.